# Design Note: Memory Stores with One Sandbox per Session

**Context.** Our service runs Claude Managed Agents, a beta on the Claude API, in a self-hosted environment. We follow the sandbox-per-session pattern: our launcher code starts a fresh sandbox with a worker inside for each session. Agents keep notes in memory stores, which are persistent collections of memory files.

**Session creation.** We name the stores in `resources` when creating a session, as we would for a cloud environment. Our Go and C# callers use `Resources`. The design stays within the limit of 8 stores per session.

**Data flow.** Anthropic's infrastructure does not place the files in our sandbox. Our worker downloads each store and syncs whatever the agent changes back to it.

**Image.** The sandbox image ships with a writable `/mnt/memory`. We decided against bind-mounting memory directories to the host, since the store already holds the durable copy of every memory.

**Launcher.** Our own code starts the worker, so it must hand over the secret belonging to the work item. Forwarding that secret is a requirement for using memory stores.

**What persists.** Two kinds of data outlive a sandbox. Memories remain in their stores. Sessions are stateful resources as well, and their transcripts stay until we delete them. Managed Agents is not eligible for zero data retention (ZDR), with one exception: self-hosted Managed Agents under Legacy ZDR.